**Something showed up in a widget Claude made for my Android phone that I want to flag. Is there a way to report it?**

Yes, the option is on the widget's page in the Claude app. Open that page by tapping the widget outside its buttons on your home screen, or by tapping the widget in Artifacts. Then tap the menu at the top and tap "Report content." The steps apply to the home screen widgets you ask Claude to make in a chat in Claude for Android, which are in beta on the Pro, Max and Ultra plans.